Tomás, a technical writer, is building an internal wiki page that links to outside examples of Claude Code configuration, and he wants one link per category. He needs to know how the examples in anthropics/claude-code-playground, a GitHub repository maintained by Anthropic's DevRel team, are divided up.

The repository's `claude-code/` directory has five subdirectories, one for each kind of setup:

```
claude-code/hooks/
claude-code/claude-md/
claude-code/settings/
claude-code/workflows/
claude-code/mods/
```

Five links therefore cover the directory: `hooks/`, `claude-md/`, `settings/`, `workflows/` and `mods/`. The folder for `CLAUDE.md` files is spelled `claude-md/`, in lowercase with a hyphen. Tomás labels the wiki list as personal setups shared as-is, since the directory's README says they are not recommendations.